A librarian named Oskar is building a Rust assistant that should first find a book in the catalog and then check which branch holds it. To keep requests small, he attached the tool list to the first request only, and his follow-up requests offer no tools for the second step.

The Rust client in the Model Context Protocol (MCP) tutorial "Build an MCP client" takes the other approach. It sends the MCP server's tools with every request to Anthropic's Messages API, so that Claude can keep calling them across turns. The `request_model` helper builds the request this way each time:

```rust
let request = MessagesRequest {
    model: MODEL_ANTHROPIC,
    max_tokens: MAX_TOKENS,
    messages,
    tools: &self.tools,
};
```

Oskar should include `tools` in the opening request and again in each request that carries tool results back. The client's query loop ends after `MAX_TOOL_TURNS` rounds.